**Claude for M365 sign-in loss in Office on the web**

In Office on the web, the Claude for M365 sign-in is vulnerable to three browser conditions. A setting or policy that blocks third-party cookies or site data is likely to stop the add-in from saving it. Safari is likely to drop it on every quit, since Safari keeps an embedded site's storage only until then. Closing a private browsing window is also likely to remove it.